Henrik, an accountant, heard that his firm's document service can be hooked up to Claude. He is about to type in the service's bare domain name from memory and hope it works.

Guessing is the wrong approach for a Claude Custom Connector, which links Claude to a remote MCP (Model Context Protocol) server hosted on the internet. The URL should come from the server's developer or administrator, so Henrik asks whoever runs it. He then enters the address in full, with the `https://` protocol and any necessary path components. The MCP example server shows what a complete URL looks like:

```text
https://example-server.modelcontextprotocol.io/mcp
```

Here `https://` is the protocol and `/mcp` is the path. With the full URL in the "Add custom connector" dialog, he clicks "Add".